Blocking new Claude API keys starts with deciding how wide the block should be. Both controls are on the Security page of the Claude Console, at `platform.claude.com/settings/security`, and an organization admin operates them. For a block limited to keys scoped to the default workspace, turn off **Allow creating new API keys in default workspace**. For one that covers the entire organization, turn off **Allow creating new API keys**.